**Q: I was poking around the claude-cookbooks classification evaluation and it looks like test conditions live in two places, the CSV and the YAML file. Have I read that correctly?**

You have, and the split depends on whether a condition varies. A test whose conditions change with each row is defined in `dataset.csv`. Conditions that are consistent across all test cases are defined in `promptfooconfig.yaml`, the file that orchestrates the Promptfoo evaluation. The CSV file also supplies the data itself: `dataset.csv` holds the same data that was used in the tutorial notebook, `guide.ipynb`. Beyond these two locations, Promptfoo, the evaluation tool the cookbook relies on, offers a wide array of built-in tests.